A report on the Claude Desktop Code tab built from Claude Code telemetry needs to combine three values: `claude-desktop`, `claude-desktop-3p` and `remote_desktop`. A report on interactive command-line sessions filters on `cli`. These strings come from the `app.entrypoint` attribute, which Claude Code attaches to its OpenTelemetry metrics and events once `OTEL_METRICS_INCLUDE_ENTRYPOINT=true` is set.